Legal work often involves extensive documents, which makes reasoning over long inputs critical. Reasoning effectively when a model's context window (the amount of text it can process at once) is used to its maximum remains a significant challenge, in the view of Harvey's Head of Applied AI, Niko Grupen. The model he credited with performing "really well at upper token thresholds" was Claude, version unspecified in Anthropic's case study on Harvey.